**Q: My notes say `CLAUDE_CODE_DISABLE_NONESSENTIAL_TRAFFIC` shuts off HTTP requests from all Claude Code mods. One of ours is still fetching. Is that a bug?**

Your notes describe older behavior. Before Claude Code v2.1.288, the variable stopped every mod's `$.http.fetch` request. From v2.1.288, a mod that your organization or your users install (a mod is a plugin that runs code inside Claude Code) can still make these requests with the variable set. It stops only two things: requests from the mods built into Claude Code, and any `$.http.fetch` request that carries the session's Anthropic credentials. To stop requests from users' mods, set `allowManagedModsOnly` in managed settings, or refuse them with an `http.fetch` hook in a policy mod, adding a `.catch` handler that refuses as well.